An interview that stopped early often still held a useful story about real work done with Claude, so Anthropic's researchers did not discard unfinished transcripts. All 129 counted toward the analysis of open-ended answers. Survey numbers rest on fewer people, between 95 and 98 per item, since only participants who got as far as the survey could answer it. This split applies to "How people check Claude's work", the Anthropic Education Report on Claude Academy participants published in September 2026.